**Formatting and checking code in the Anthropic Python SDK**

To tidy code in anthropic-sdk-python, including the code blocks inside `README.md` and `api.md`, a contributor needs the script that applies `ruff format` and `ruff check --fix`, which is `./scripts/format`. Verifying the code is a separate job. It covers type checking with mypy and with pyright in strict mode, a ruff pass, a check on dependency caps and a smoke test that runs `import anthropic`. All of those checks are bundled in `./scripts/lint`.